**Close calls and new jurisdictions**

When an employment question is a close call, or concerns a new jurisdiction, outside counsel must be engaged before any legal advice specific to that country or jurisdiction is produced. Anthropic states this limit in the README of its Employment Counsel Plugin, known as `employment-legal` in the GitHub repository anthropics/claude-for-legal, where outside counsel appears as one of the plugin's prerequisites.